**Ctrl+C twice while viewing permission rules in Claude Code**

Pressing Ctrl+C two times while looking at a rule's details, the built-in rules or a delete confirmation no longer quits Claude Code; it steps back or cancels. This has held since release 2.1.318, which changed those views to use the standard dialog. All three views belong to the `/permissions` command.